Months before his employer bought a Claude plan, a sales engineer subscribed to Claude Pro using his work email. Now he is joining the company's organization on that same address and wonders what becomes of his existing account.

Anyone with a Free, Pro, Max or Ultra account on the same email as the Team or Enterprise organization they're joining gets two options:

- Keep both accounts. The personal account remains active, and he switches between it and the organization account from the account menu.
- Use the organization only. He selects "Bring what you can" or "Start fresh," which moves nothing. The personal account then closes and will be deleted under Anthropic's data retention practices.

"Bring what you can" doesn't move everything; custom skills, Claude Docs and connected apps are examples of what stays behind.